Replying the moment a tool call's event comes through the stream, instead of after an idle event, is the correct timing for certain calls in Claude Managed Agents (beta). One group consists of calls cross-posted to the primary thread by the threads of a dynamic workflow run; for these the client does not hold off until a `requires_action` idle appears. The other group is every call made with async tools, each of which the client answers at its own event.